**Q: I'm curious about the personality side of this. When Gambit Robotics' device talks you through dinner, what is it supposed to sound like?**

Co-founder Nicole Maffeo described it in Anthropic's case study on Gambit Robotics: "Claude's responses feel like a calm, competent sous-chef next to you, not a robotic checklist or a verbose explainer." Tone was one of Gambit's three deciding factors in choosing Claude for the kitchen device, alongside reasoning and context. Maffeo tied tone to the setting where the product works, saying, "That trust and clarity are critical when AI is guiding people in a physical environment."